**TLS termination and certificate trust in srt on Windows**

The Anthropic Sandbox Runtime (srt) filters network traffic through proxies, and its `network.tlsTerminate` setting involves a man-in-the-middle (MITM) certificate authority (CA). How a client comes to trust that CA on Windows depends on the client's TLS stack.

Clients that use Schannel are the only ones that read the sandbox user's certificate store, and they do not run inside the sandbox. For that reason `network.tlsTerminate` does not need the MITM CA in that store. The function `windowsTrustCa()` and the command `srt-win user trust-ca` are still available, but `initialize()` no longer checks for them.

Clients that bring their own TLS stack, namely msys2 `curl`, git on its OpenSSL backend, Node and Python, are covered by the env-var trust layer. The trust bundle that srt uses on macOS and Linux is passed into the sandbox through variables such as `NODE_EXTRA_CA_CERTS`, `SSL_CERT_FILE`, `CURL_CA_BUNDLE`, `GIT_SSL_CAINFO` and `CARGO_HTTP_CAINFO`. So that the sandbox account can open the file, the bundle's path is added to the session's `allowRead` grant.

The experimental MXC backend (`windows.backend: 'mxc'`) does not support `network.tlsTerminate`, and `initialize()` refuses the combination. Credential masking of request headers is therefore unavailable there. It is one of three settings refused with `backend_unsupported` because MXC cannot express them with their usual meaning. The second is `network.allowLocalBinding: true`, per session or per command, since nothing outside the container can connect in. The third is session-level `filesystem.disabled`: MXC is allow-list in both directions, and the nearest request would restrict rather than lift restrictions. Used per command, `filesystem.disabled` keeps the session's policy, as it does on srt-win.